Wen's warehouse assistant shows ordinary answers a few words at a time, but the requests in which the app gives Claude tools still use a call that waits for the whole response. During that wait, staff look at a spinner. Wen assumed that showing output as it arrives was possible only for plain text.

Streaming on the Claude Messages API is not limited to text replies. When an app gives Claude tools, the tool calls can be streamed too.

The usual text loop won't surface them by itself. A streamed reply is a series of events, and in the Python SDK `stream.text_stream` reads all of those events and hands the code only the text. The Claude Academy lesson "Streaming tool calls: No more frozen spinners," in the course Tool use with the Messages API, teaches how to stream tool calls.